A bad MCP server entry in a Claude Code plugin can be caught before the plugin loads. Claude Code drops certain entries in a plugin's `.mcp.json` at load time, and on v2.1.281 or later you can have those same entries flagged as errors in advance. The shell command that does it is `claude plugin validate`, which you can run as `claude plugin validate .` inside the plugin directory.